A disclaimer footer goes on a math lesson plan when Claude has had to ground it in standards from best knowledge, which is the instruction for cases where the Learning Commons Knowledge Graph connector is not connected. Where the connector is available, Claude is pointed instead to the file `references/learning-commons-kg.md` and works from its Mathematics section. Both paths are laid down in the math reference of `k12-lesson-plan-creation`, the lesson-planning skill included with Claude for Teachers.